# Code review: a Python check on Purview labels from the Compliance API

**Context.** The script reads uploaded files from the Compliance API's Get chat messages endpoint (`GET /v1/compliance/apps/chats/{claude_chat_id}/messages`). A file in a message's `files` list has a field named `purview_sensitivity_labels`, which reports the Microsoft Purview sensitivity labels the file had at upload time. It is one of Found, NotApplicable, Unreadable or NotChecked, or it is null.

**Submitted code**

```python
def is_labeled(file):
    return file["purview_sensitivity_labels"]["type"] == "found"
```

**Comment 1: null breaks this.** The field is null when no answer is available. One cause is that Anthropic had not enabled the field for the organization when the file was uploaded. It is also null for every project file.

**Comment 2: `found` does not mean labeled.** A `found` result can hold an empty `labels` list, and that combination is the only one that means the file had no label. A rule that looks for labeled files has to test the entries of `labels`, not only `type`.

**Comment 3: False hides the unknown case.** Returning False for every other `type` reads as "unlabeled". A `type` the client does not recognize should count as an answer that is not known.

**Suggested revision**

```python
def label_entries(file):
    result = file.get("purview_sensitivity_labels")
    if result is None or result["type"] != "found":
        return None          # cannot conclude the file was unlabeled
    return result["labels"]  # [] means no label; otherwise test the entries
```

**Comment 4: limit what the result drives.** The label values come from unsigned text inside the file. Use them as a signal that raises an alert, and do not record them as proof of how the file is classified.